Rafael, a student building a C# weather server for Claude for Desktop, notices that he has copied the same steps into every function: send a request, check that it succeeded, parse the JSON.

The C# Model Context Protocol (MCP) quickstart weather server simplifies JSON request handling with an extension class for `HttpClient`:

```csharp
using System.Text.Json;

internal static class HttpClientExt
{
    public static async Task<JsonDocument> ReadJsonDocumentAsync(this HttpClient client, string requestUri)
    {
        using var response = await client.GetAsync(requestUri);
        response.EnsureSuccessStatusCode();
        return await JsonDocument.ParseAsync(await response.Content.ReadAsStreamAsync());
    }
}
```

`ReadJsonDocumentAsync` calls `GetAsync` on the URI, then `EnsureSuccessStatusCode()`, and returns the response stream parsed into a `JsonDocument`. Rafael's tools, the functions an LLM can call with user approval, now fetch National Weather Service API data in one line:

```csharp
using var jsonDocument = await client.ReadJsonDocumentAsync($"/alerts/active/area/{state.ToUpperInvariant()}");
```